Sixty-four entries is the ceiling for a web search domain filter on a Claude Managed Agents agent defined in Terraform, and zero entries is not allowed: rather than passing `[]`, which is rejected, the configuration leaves the field out. Entries are bare hostnames like "ads.example.com". A scheme or port is not permitted, while a path suffix may be added. These rules govern both `web_search.allowed_domains` and `web_search.blocked_domains` in the `anthropic_beta_agent` resource of the Anthropic Terraform provider.

```terraform
# inside tools.agent_toolset_20260401.configs.web_search
blocked_domains = ["ads.example.com"]
```